A freelance web developer liked following Claude's to-do list during multi-step jobs. After updating Claude Code and working on Sonnet 5, she no longer sees one and wonders whether something broke.

Nothing did. Starting with Claude Code 2.1.233, the todo and task-tracking tools are no longer available on Opus 4.8, Sonnet 5, Fable 5, Mythos 5 and newer models. The affected tools are TaskCreate, TaskGet, TaskUpdate, TaskList and TodoWrite.

She can bring them back with an environment variable set before launching Claude Code:

```bash
export CLAUDE_CODE_ENABLE_TODO_TOOLS=1
claude
```

With `CLAUDE_CODE_ENABLE_TODO_TOOLS=1` in place, the tools return on those models.